Resuming an interrupted task on a remote host became a manual step in Claude Desktop v2.31226.0 (2026-10-08): selecting the session in the sidebar picked the work back up, and it no longer continued by itself. The same release explained failures better. If the host's sign-in had expired while the app was closed and the task was dropped, the app reported that reason, and stopped tasks offered Try again. These changes applied to Code SSH sessions.